Two teammates compare notes: Priya confirms every multi-agent run in Claude Code, while Tom was asked once and never again. Priya suspects a broken install.

The difference comes from the permission mode, which decides when Claude Code asks for approval of a dynamic workflow, a script that orchestrates many subagents (paid plans, API access and supported cloud platforms; enabled in `/config` on Pro).

| Mode | Approval prompt |
| :- | :- |
| Manual, accept edits | Every run, unless **Yes, and don't ask again** was chosen for that workflow in the project |
| Auto | First launch only |
| Bypass permissions | Never; the run starts immediately |

Tom's experience matches auto mode, where any **Yes** records consent in user settings and later launches begin unprompted. Auto mode skips the prompt entirely when ultracode, the setting that lets Claude plan workflows automatically, is on. Priya's matches manual or accept edits mode.